**Q: I want Claude Code to use my own ripgrep install. Does `USE_BUILTIN_RIPGREP` have to be a shell variable, or can it go in a config file?**

Either place works. You can set `USE_BUILTIN_RIPGREP` to `0` in your shell environment, or you can put it in the `env` block of Claude Code's `settings.json`. The settings file version looks like this, with the value written as the string `"0"`:

```json
{
  "env": {
    "USE_BUILTIN_RIPGREP": "0"
  }
}
```

A value of `0` makes Claude Code use the system `ripgrep` rather than the binary bundled with it. Install your platform's `ripgrep` package first, then set the variable.